The `create` method on `client.user_profiles` in the Python SDK (`client.userProfiles.create` in TypeScript) registers an end customer on the Claude API and returns a user profile. It sends no message. Attribution happens in a separate call, where the profile's `id` goes to `client.messages.create` as `user_profile_id`:

```python
profile = client.user_profiles.create(name="Example Corp")
message = client.messages.create(
    model="claude-opus-5-6",
    max_tokens=16000,
    messages=[{"role": "user", "content": "Hello"}],
    user_profile_id=profile.id,
)
```

Creation isn't idempotent, so run it once per customer and store the `uprof_` ID on your customer record. Each SDK spells the `user_profile_id` argument in its own casing.